An XML skeleton in a prompt tells Claude what a repeatable report looks like through three devices. Nested sections fix the hierarchy: `<summary>`, `<top_products>`, `<regional_performance>` and `<action_items>` sit inside `<report>`. Sample values fix each field's format: `$0.00` for money, `0` for counts and `0.0%` for growth. An ellipsis after an element marks it as repeating. One section of such a skeleton:

```text
<regional_performance>
    <region>
        <name>Region Name</name>
        <revenue>$0.00</revenue>
        <growth>0.0%</growth>
    </region>
    ...
</regional_performance>
```